**Tenant restriction refusals do not reveal the allowlist**

A tenant restriction in Claude for Government refuses requests from tenants that are not listed in the `Anthropic-Allowed-Tenant-Ids` header set by an agency's network appliance, such as a forward proxy or secure web gateway. The refusal never tells the blocked user which tenants are permitted. For that reason, administrators should keep a record of the allowlist alongside the proxy configuration, so the help desk can answer user questions without inspecting the appliance.